Eight meeting callbacks are left as empty overrides in the Zoom plugin's Windows Meeting SDK example (`anthropics/knowledge-work-plugins`), where only `onMeetingStatusChanged` does any work. Seven are unconditional: `onMeetingStatisticsWarningNotification`, `onMeetingParameterNotification`, `onSuspendParticipantsActivities`, `onAICompanionActiveChangeNotice`, `onMeetingTopicChanged`, `onMeetingFullToWatchLiveStream` and `onUserNetworkStatusChanged`. The remaining one sits behind a preprocessor guard:

```cpp
#if defined(WIN32)
    void onAppSignalPanelUpdated(IMeetingAppSignalHandler* handler) override {}
#endif
```

All of them are overridden in the listener class that gets registered on the meeting service with `SetEvent`, a class derived from `IMeetingServiceEvent`.